Two appliance manuals feed a home-repair chatbot: a short one for dishwashers and an enormous one for heat pumps. Both sit at the start of the prompt and are reused through the prompt cache. The developer needs caching rates for the Haiku models.

On Claude Haiku 5.5 they depend on prompt size. Per million tokens:

| Model and prompt size | 5-minute write | 1-hour write | Cache hit |
| --- | --- | --- | --- |
| Claude Haiku 5.5, up to 100,000 tokens | $0.125 | $0.20 | $0.01 |
| Claude Haiku 5.5, over 100,000 tokens | $0.625 | $1 | $0.05 |
| Claude Haiku 4.5 | $1.25 | $2 | $0.10 |

A write stores a prompt prefix in the 5-minute or 1-hour cache, and a hit reads it back and refreshes it. Dishwasher prompts of 30,000 tokens use the first row. Heat-pump prompts of 140,000 tokens use the second.